**`ChatBot`: module, role and main methods**

`ChatBot` encapsulates the interactions with the Anthropic SDK in Anthropic's customer support agent guide for Claude. Python developers place it in `chatbot.py`; in another language it goes in the equivalent module. The class is built around two main methods: one calls the Claude API to generate a message, and the other processes each incoming user input. In outline, with bodies omitted:

```python
class ChatBot:
    def __init__(self, session_state):
        self.anthropic = Anthropic()
        self.session_state = session_state

    def generate_message(self, messages, max_tokens): ...

    def process_user_input(self, user_input): ...
```